A developer on a real-estate listing product keeps a table of the Claude API features the app calls, copying each one's published status into columns. The newest row is for the setting that lets long property descriptions appear while Claude writes them into a tool argument. The data retention column is empty.

That row is fine-grained tool streaming, enabled by setting `eager_input_streaming` to `true` on a user-defined tool in a streaming request. The feature is eligible for zero data retention (ZDR). The eligibility has a qualifier: restrictions apply to Covered Models. An accurate entry therefore reads "ZDR eligible, restrictions apply to Covered Models".

For the other columns, the feature's status is stable, and it delivers tool input without server-side buffering or JSON validation, which means the app may receive partial or invalid JSON.